**`managed-config.txt` in the Claude Desktop diagnostic report**

`managed-config.txt` shows what Claude Desktop read from the Claude Desktop policy for `isLocalDevMcpEnabled` and `isDesktopExtensionEnabled`. To get it, go to **Help > Troubleshooting > Generate Diagnostic Report** in Claude Desktop, click **Export to file**, and open the saved `.zip` file. Each of the two keys is listed with its value, marked as a default if the policy didn't set it. If the report has no such file, Claude Desktop read no key from the policy.